**Briefing: the Claude Code prompt cache and how it breaks**

*Basis.* The points below come from Lydia Hallie's August 14, 2026 article for Anthropic on running efficient Claude Code sessions.

*What the cache is.* A request that begins with exactly the same tokens as one the server just handled produces the same state for that shared opening. The server keeps the state and runs prefill, the reading of input tokens, only on what follows.

*What it costs.* A cache read is billed at a fraction of the input price, because loading state is cheaper than computing it. A cache write runs above normal input, up to 2x, since the server must also hold the state afterwards. Each token is written once and then read cheaply on every subsequent turn.

*Who manages it.* Claude Code handles caching on every request, and there is no setting to turn on. Users can still break the cache and cause cost spikes.

*How matching works.* The match runs from the very start of the request, and requests always go out in one order: tool definitions, the system prompt, then the conversation, with `CLAUDE.md` at its front. A change anywhere in that prefix forces everything behind it through prefill again. A tool result added at the end disturbs nothing.

*Avoidable breaks.* Switching `/model` or `/effort` mid-conversation can discard the cache, so both are best set before starting.

*Expiry.* The cache lapses after an hour on a subscription, or five minutes on an API key. Hallie recommends running `/compact`, which summarizes the conversation, before a break, because the summary is much cheaper to produce while the conversation remains cached.